**Is something broken? Token counts for a linked customer's profile keep climbing, but "Your spend" stays flat.**

That pattern is correct for requests that the customer pays for. With Linked billing, a beta feature of Claude Platform OAuth, a request billed to a linked customer adds to **Requests** and **Tokens** on your User profiles page in the Claude Console (https://platform.claude.com/customers/user-profiles), and **Your spend** doesn't count it. The request belongs to that profile's usage because it named the profile in the `anthropic-user-profile-id` header, while the cost went to the customer's Claude organization. The money shows on the customer's side, on their Linked platforms page. Your page refreshes about once an hour, and a request can take a few hours to appear.